**Hot reload of a Claude Code mod under `--plugin-dir`**

Hot reload is what Claude Code (v2.1.287 or later) does when a mod's hooks module, its JavaScript or TypeScript code file, is edited and saved during an interactive session started with `--plugin-dir`. A transcript line reports that the mod reloaded and lists its hooks. Every reload calls the exported `register` function again, so in the example mod `first-mod` the counter `calls` returns to `0`.

```javascript
let calls = 0 // back to 0 after each reload

export function register(on) {
  on('tool.call', async ($, e, next) => {
    calls += 1
    return next(e)
  })
}
```